**Q: How does the shopping agent in the commerce-agents telecom example know about my upgrade eligibility or my bill?**

A: That information comes from `MockTelecom`, defined in `api/mock_telecom.py` of the telecom example in Anthropic's anthropics/commerce-agents repository. `MockTelecom` is the example's `StorefrontBackend`, the backend that serves the storefront from the fixture data. Its `get_account_context` supplies the account context that the agent reads every turn, covering upgrade eligibility, trade-in and the bill. The same class provides `get_disclosure`, which returns the service facts behind `present_disclosure`. In the ACME Mobile storefront, a plan's service facts are shown before the plan goes in the cart.